A finance professor preparing a lecture wants a real case showing what a bank does with the time an AI tool frees up. Does the work simply finish sooner, or does the saved effort go somewhere else?

Anthropic's November 9, 2026 article about JPMorganChase gives one account. According to Anthropic, work in JPMorganChase's Commercial and Investment Bank moved into production faster with Claude. The firm then redeployed that capacity against its business priorities, so the time gained went toward other work the business had ranked as important. The professor can cite this as Anthropic's description of the rollout at that date. The article appeared as JPMorganChase was extending Claude, including Claude Code, to more employees beyond engineers.